Halfway through a long eval of a code-review bot, a developer builds the results page and sees the newest prompt variant far ahead. He is ready to share it with his team, although cases are still finishing in the background.

That lead may not survive. In the claude-api skill's eval hill-climbing workflow (`/claude-api hillclimb`), the report builder should run only after the round's eval runner has exited. While the runner is still appending results, the variant's row shows scores from however many cases have landed so far, and a partial read can flip sign when the batch finishes. The full viewer, `build-report.mjs`, badges such a row as a partial `N/M cases` run. The lite builder, `build-report-lite.mjs`, gives a quieter signal and just shows a lower case count. Neither version should be published; he should wait and rebuild.